**Q: If the right table is in our data model and it's well documented, the analytics agent is bound to find it, isn't it?**

Not necessarily. Anthropic's article "How Anthropic enables self-service data analytics with Claude", dated June 3, 2026, has a name for exactly this case: "retrieval failure". The right information may actually be in the data model and properly annotated, yet the agent simply doesn't find it because the search space is so vast. The authors count retrieval failure among the three failure modes that account for an overwhelming majority of inaccurate responses, and in Anthropic's agentic data stack it is the problem that skills address.